**`CLAUDE_HELPER_CONTEXT` in Claude Desktop on 3P**

`CLAUDE_HELPER_CONTEXT` is set by Claude Desktop on 3P (third-party mode) for the credential helper script, the executable at the path in `inferenceCredentialHelper` that prints the inference credential. Its purpose is to let the script decide whether to prompt the user. A script that does prompt must still keep the prompt off standard output, which may hold only the token or the JSON object with `token` and `headers` fields.